**Worked example: from a club logo to an order with the Fourthwall plugin for Claude**

Suppose a running club wants a few hoodies bearing its logo, and its organizer has added the Fourthwall plugin to Claude.

*The artwork.* The organizer begins with the logo. Fourthwall's Claude marketplace listing says the plugin turns a logo or image into real products, and hoodies appear among its examples beside t-shirts, hats, mugs, stickers, plushies and other swag or apparel. The plugin's tool list includes two tools with images in their names, `analyze-image` and `confirm-image-upload`. It also has two sets named for brands: `brand_analyze` with `brand_analyze_start` and `brand_analyze_status`, and `brand_extract_assets` with `brand_extract_assets_start` and `brand_extract_assets_status`.

*The design.* Next the organizer types an idea, such as trying the hoodie in another color or moving the logo. The listing says typed ideas produce live previews for different colors and design placements, so the organizer can compare options before committing.

*The order.* Once the organizer is happy with a preview, an order can be placed. The club needs only a handful of hoodies, which fits the listing's statement "No minimums required."

The plugin lists eleven tools whose names begin with `checkout_session`:

- `checkout_session`
- `checkout_session_add_product`
- `checkout_session_blanks`
- `checkout_session_checkout`
- `checkout_session_colors_save`
- `checkout_session_detail_previews`
- `checkout_session_editor_init`
- `checkout_session_editor_save`
- `checkout_session_payment_status`
- `checkout_session_retry`
- `checkout_session_status`

Had the club wanted mugs or stickers instead, the listing describes the same sequence of typing ideas, previewing and ordering.